`inference_geo` is rejected by Claude models earlier than Claude 4.6. The parameter specifies where inference runs on the Claude API, and including it in a request to an older model such as Claude Opus 4.5 or Claude Haiku 4.5 returns a 400 error. This field has to be left out for those models:

```
inference_geo: "us"
```

The 1.1x multiplier for US-only inference never reaches these earlier models, which always use standard pricing.